**Q: We're moving our Claude app to a new model next month, and I also want to rewrite the system prompt. I figured we'd make the changes and think about evals afterward. Is that the normal order?**

The typical order is the reverse. An eval measures whether your Claude app is working, by running it on a set of example inputs and grading each output. People usually build one when they are about to change something and need to know whether the change helped. Migrating to a new model, rewriting a prompt and adding a tool are the standard triggers, and you have two of them coming. The `claude-api` skill's `/claude-api build-eval` command is meant for this situation and interviews you to produce a runnable eval.